A public library's cataloging helper is a set of bash scripts that call the Claude API through `curl`. Two home-made pieces cause most of the upkeep. Every response is piped into `jq` to pull out one value, so `jq` has to be present on each branch's machine. A hand-written loop also fetches lists one page at a time.

Both jobs are built into the `ant` CLI, the command-line tool for the Claude API. Its `--transform` option takes a query that extracts fields from the response, which makes a separate tool such as `jq` unnecessary. For list endpoints, the API calls that return results in pages, `ant` paginates automatically, so the loop can be deleted. The developer replaces each `curl` call with the matching `ant` subcommand, such as `ant messages create` for the Messages API, and adds `--transform` wherever only part of the response is wanted.